**Q:** I put `MaxIterations` next to `MaxTokens` when setting up the Go tool runner for Claude, since both are limits. The compiler rejects it. Where does it belong?

**A:** One level up. In the Anthropic Go SDK's beta tool runner, `anthropic.BetaToolRunnerParams` is the outer struct and holds `MaxIterations` directly. Request fields such as `Model`, `MaxTokens` and `Messages` sit inside its `BetaMessageNewParams` field:

```go
runner := client.Beta.Messages.NewToolRunner(
    []anthropic.BetaTool{weatherTool},
    anthropic.BetaToolRunnerParams{
        BetaMessageNewParams: anthropic.BetaMessageNewParams{
            Model:     "claude-opus-5-6",
            MaxTokens: 16000,
            Messages: []anthropic.BetaMessageParam{
                anthropic.NewBetaUserMessage(anthropic.NewBetaTextBlock("What's the weather in Paris?")),
            },
        },
        MaxIterations: 5,
    },
)
```

In this snippet, `client` is your SDK client and `weatherTool` is a tool built with `toolrunner.NewBetaToolFromJSONSchema`. Tools are the first argument to `client.Beta.Messages.NewToolRunner`, passed as a `[]anthropic.BetaTool`, and the params struct is the second.